CI jobs that call Claude Code seem slow to begin on one runner, and the site reliability engineer responsible has been wrapping the command in a stopwatch. That gives her a total but doesn't show which part of startup takes the time.

Claude Code can break startup down for her. With `CLAUDE_CODE_EMIT_STARTUP_TIMING` set to `1`, the first `init` message in the stream gains a `startup_timing` object listing the duration of each startup phase.

Two conditions apply. Claude Code must be v2.1.274 or later, and the run must go through the Agent SDK or use the flags `--print`, `--output-format stream-json`, and `--verbose` together. In the CI job she sets:

```bash
export CLAUDE_CODE_EMIT_STARTUP_TIMING=1
claude --print --output-format stream-json --verbose
```

She then reads `startup_timing` from the first `init` message to see the per-phase numbers.